**We lean heavily on subagents in Claude Code. Is there a separate knob for how long their prompt cache lives?**

There is. Subagent requests fall into the "everything else" bucket, which covers requests made outside the main conversation. Set that bucket's time to live (TTL) with the `subagentPromptCacheTtl` setting or the `CLAUDE_CODE_SUBAGENT_PROMPT_CACHE_TTL` environment variable:

```bash
export CLAUDE_CODE_SUBAGENT_PROMPT_CACHE_TTL=1h
```

The accepted values are `5m` and `1h`; Claude Code ignores any other value. You need Claude Code v2.1.242 or later for either control.

Despite "subagent" in the names, these controls apply to the whole bucket, which also includes workflows, in-process teammates, forks, compaction, and session titles. The main conversation has its own controls, `promptCacheTtl` and `CLAUDE_CODE_PROMPT_CACHE_TTL`.